**Once responses start coming in, what can I actually do with them through Jotform in Claude?**

According to Jotform's listing in the Claude marketplace, the connector lets you view submissions in real time and filter the responses by describing in natural language what you want to see. For analysis, the listing says it can summarize feedback, compare results, identify trends, uncover recurring themes and generate actionable insights from your form data. One of its sample requests reads: "Analyze submissions from my employee evaluation form and highlight recurring strengths and improvement areas."